The rpg-maker-project skill is included in Living World Kit Lite for RPG Maker, a Claude plugin by oasis-b. Its description gives the situations it is meant for, among them a user who works on an RPG Maker MV or MZ game, asks how something in the project works, asks why an event, door, quest or switch does not do what they expect, or wants bugs found.